`devexpress-winforms-ai-chat` is an AI agent skill included in Dx Winforms, the DevExpress plugin in the Claude marketplace. Its subject is the DevExpress WinForms `AIChatControl`. The skill covers NuGet setup, the project SDK change, and AI client registration for OpenAI, Azure OpenAI and Ollama. It also covers adding the control to a form and streaming.